# How a workshop agent's README is organized in anthropics/agent-sdk-workshop

The anthropics/agent-sdk-workshop repository provides a README template for documenting a new workshop agent, located at `extend/_template/README.md`. The page opens with the agent's name as its title, shown in the template as the placeholder `[Agent Name]`. Directly below the title comes a single sentence that says what the agent does and who it's for.

Four sections follow that opening, in this order:

1. "The scenario"
2. "How to run"
3. "What to tinker with"
4. "The edge case to watch"

An outline of the headings shows the shape of the whole document:

```markdown
# [Agent Name]

## The scenario
## How to run
## What to tinker with
### Component selection
### The system prompt
### Good test prompts
## The edge case to watch
```

"How to run" is the shortest of the four. It holds one shell command, in which `<name>` is a placeholder for the agent being documented:

```bash
./workshop breakout <name>
```

Only "What to tinker with" is divided further. Its three subsections are "Component selection", "The system prompt" and "Good test prompts". The first two describe changes a reader can make to the agent, and the third supplies inputs to try against it.

Read from top to bottom, a finished README tells a workshop participant what the agent is, what situation it faces, how to start it, what to change, and which case deserves close attention.